**I run engineering at a company where most developers have never trained a model. How did AppFolio let non-specialists ship AI features safely?**

AppFolio, a real estate software company that uses Claude, followed a platform-first strategy. It centralized critical functions such as ML ops (machine learning operations), security, and data governance, creating a foundation that any team could use safely. Anthropic's case study says this proved crucial when generative AI emerged. Chief Scientist Christfried Focke described the effect on engineers: "It's made it less onerous on our developers who may not be ML experts." He said those developers "can now implement AI in a safe and sustainable way, which has really accelerated our impact to customers."